**Q: For reproducible runs I need to know exactly which revision of our repo skills a session uses. What decides that, and can it shift mid-run?**

The checked-out state of the repository decides it. In Claude Managed Agents (beta), the `github_repository` resource accepts a `checkout` value (`Checkout` in C# and Go) naming a branch or a commit, and discovered skills come from there. Leave it unset and they come from the repository's default branch. Setting a commit ties the skills to that exact revision.

Pushes during the run don't shift it. The platform scans `.claude/skills` one time, as the session starts, and commits pushed afterward aren't picked up. When a teammate edits a skill while your session is active, you need to start a new session to load the updated version.